**Side by side: LINQ filtering versus `TryPick*` for Claude replies in C#**

`client.Messages.Create` in the Anthropic C# SDK returns a message whose `Content` list holds `ContentBlock` values. A `ContentBlock` is a union wrapper around one concrete variant, such as `TextBlock` for answer text or `ThinkingBlock` for the model's reasoning. Two idioms reach the variant inside. Both are shown against a Claude Opus 5.6 request that sets `Thinking = new ThinkingConfigAdaptive { Display = Display.Summarized }`. That assignment compiles without a wrapper, because the property's type, `ThinkingConfigParam?`, converts implicitly from the concrete variant classes.

**LINQ suits a single block type.** `.Value` unwraps each item, and `OfType<T>` then keeps the wanted type:

```csharp
foreach (var text in response.Content.Select(b => b.Value).OfType<TextBlock>())
{
    Console.WriteLine(text.Text);
}
```

The `Select(b => b.Value)` step is required, since the list items are wrappers and not the blocks themselves. Swapping in `.OfType<ThinkingBlock>()` selects the reasoning instead.

**`TryPick*` suits several types in one loop.** Each method narrows the union and hands the variant back through an `out` variable:

```csharp
foreach (var block in response.Content)
{
    if (block.TryPickThinking(out ThinkingBlock? t))
        Console.WriteLine($"[thinking] {t.Thinking}");
    else if (block.TryPickText(out TextBlock? text))
        Console.WriteLine(text.Text);
}
```

| Need | Idiom |
|---|---|
| Only the answer | `.Select(b => b.Value).OfType<TextBlock>()` |
| Only the reasoning | `.Select(b => b.Value).OfType<ThinkingBlock>()` |
| Both, in response order | `TryPickThinking` and `TryPickText` |

Neither idiom depends on position. That matters because a response that includes thinking places one or more `ThinkingBlock` items ahead of the `TextBlock`, so the first item of `Content` is not the answer in that case.